CLAUDE.md imports in Claude Code are lines that pull another file into the CLAUDE.md guidance file by putting @ before its path:

```
@.claude/conventions/testing.md
```

At launch, Claude expands each imported file inline, exactly at the point where it was referenced. All of the imported text therefore loads up front. Imports make a long file easier to organize, but they do not reduce the amount of context Claude has to read.